**The question that arrives right after the ticket**

Just after his backup server accepts a job from Claude Code, Deshawn sees a new request come in, and it repeats steadily. He needs to know how to reply.

This is the polling step of the Model Context Protocol (MCP) tasks extension. Right after a server answers `tools/call` with a task, Claude Code sends `tasks/get` with `{ "taskId": ... }` and repeats it once per poll interval. The extension requires the response to carry `"resultType": "complete"` along with `taskId`, `status`, `createdAt`, `lastUpdatedAt` and `ttlMs`:

```json
{
  "resultType": "complete",
  "taskId": "backup-5512",
  "status": "working",
  "createdAt": "2026-10-22T14:03:07Z",
  "lastUpdatedAt": "2026-10-22T14:04:30Z",
  "ttlMs": null
}
```

`ttlMs` may be `null`, and `statusMessage` and `pollIntervalMs` are optional. The job's state goes in `status`, which reads `working` here because the backup is still running.